Users of the Brand Voice plugin for Claude Cowork do not have to collect sources by hand before brand guidelines are generated, because the discovery report serves as the structured input to the guideline-generation skill. That report comes back from the discover-brand agent through the Task tool. The instruction for Claude to hand it straight on to guideline generation is written in the plugin's `discover-brand` skill.